An in-house lawyer's running log and a timeline of facts meant for advocacy do different jobs, even when some items appear in both. Decisions, updates, procedural milestones and internal strategy notes belong to the log, which is the file `history.md`. The advocacy-facing timeline lives in `chronology.md`. Keeping the two files apart is deliberate: their contents can overlap, but they are not merged. This separation applies in the in-house `--matter` mode of the /chronology skill, found in the litigation-legal plugin of Anthropic's GitHub repository anthropics/claude-for-legal.